**Using `client.beta.messages.tool_runner()` in three steps**

`client.beta.messages.tool_runner()` is the Anthropic Python SDK's beta method for the tool runner, which executes Claude's tool-use loop automatically. Step one is defining each tool as a function. Step two is passing the list of those functions to the method in `tools`. Step three is retrieving the final message once the loop completes.

```python
import json
import anthropic
from anthropic import beta_tool

client = anthropic.Anthropic()

@beta_tool
def list_calendar_events(date: str) -> str:
    """List all calendar events on a given date.

    Args:
        date: Date in YYYY-MM-DD format.
    """
    return json.dumps({"events": []})

final_message = client.beta.messages.tool_runner(
    model="claude-opus-5-6",
    max_tokens=1024,
    tools=[list_calendar_events],
    messages=[{"role": "user", "content": "What is on my calendar for March 30, 2026?"}],
).until_done()
```